**Identifying which membership to update**

To change a service account's role in a workspace, the Claude API has to know which workspace and which service account the request concerns. Both values go in the URL path, while the body holds the new role. The workspace's ID fills the string parameter `workspace_id`, and the service account's ID fills the string parameter `service_account_id`. With shell variables standing in for the IDs, the URL for Update Service Account Workspace Member reads:

```
https://api.anthropic.com/v1/organizations/workspaces/$WORKSPACE_ID/service_accounts/$SERVICE_ACCOUNT_ID
```